**New to Claude Code on Windows. I was told it has no PowerShell tool at all. True?**

That information is out of date. Claude Code 2.1.84, released March 26, 2026, added a PowerShell tool for Windows. It shipped in that release as an opt-in preview, which means it was a preview feature that users had to choose to turn on.

Releases in the following days kept working on it. Version 2.1.85 (March 26, 2026) improved PowerShell dangerous command detection, and 2.1.89 (April 1, 2026) made `/env` apply to PowerShell tool commands, where it had previously affected only Bash. Run `claude --version` to check that your install is 2.1.84 or later.